An enrollment link is created by the platform for a customer's user profile when that customer applies directly to Anthropic for Enterprise Frontier Safeguards (EFS) on Claude Platform. The platform sends the customer the "Apply from a vendor's link" instructions and creates the link when the customer is ready. The link is skipped in one case: the customer reports having already linked the user profile for their internal use.